**Q: My helper saves a file to `./token-cache`. It works when I run it by hand, but the write fails when Claude Desktop on 3P runs it. Why?**

The relative path is the likely cause. A relative path such as `./token-cache` resolves against the helper's working directory. When Claude Desktop on 3P runs a credential helper, the executable that prints the inference token, that directory can be a system folder that users can't write to, such as `/` on macOS and Linux or `System32` on Windows.

Replace `./token-cache` with a full path to a location the user can write to. Do the same for every other file the helper touches, since the advice to use full paths covers the files it reads as well as those it writes.